**Beginner question: I keep seeing `compact-2026-09-04` in examples. What is that string for?**

It's a beta header. Beta headers let you use experimental features and new model capabilities before they're part of the standard Claude API. This particular one is required for compaction with preserved thinking, a beta on select models such as Claude Fable 5.1, where the API summarizes older messages and thinking in the kept turns can remain valid.

In Anthropic's Python SDK, you list beta headers in the `betas` argument:

```python
response = client.beta.messages.create(
    model="claude-fable-5-1",
    max_tokens=8192,
    betas=["compact-2026-09-04"],
    messages=history,
)
```

Here `history` holds your messages. Since `betas` is a list, one request can carry more than one header.